**Search tools in Viberate music data**

Viberate music data, a music industry plugin in the Claude marketplace, has three search tools among those on its listing. Each name begins with `search_` and ends with the kind of thing it refers to:

```
search_artists
search_festivals
search_tracks
```

The three names match three of the subjects in the plugin's summary, namely artists, festivals and tracks. Charts, the fourth subject in that summary, have no search tool of their own in the list.